**Why a plain HTTP request fails in a Claude Tag channel**

An ordinary web request can fail in a Slack channel, with Claude reporting a blocked network request, a disallowed host, or a page it can't fetch. Claude Tag channel sessions deny outbound network access by default, so something has to permit the host first. Permission can come from a connector covering the channel, from an allowed domain covering it, or from the network access setting of the environment those sessions use. For traffic routed through it, the component that refuses every other host is Agent Proxy.